The daily renewal in a Claude Enterprise MCP tunnel install signs a new server certificate with that install's certificate authority (CA) once 30 days or less remain on the current one. It applies to the setup token and your own CA options. No token or API call is required, and the install's proxy doesn't need a restart. Check renewal on each install of the tunnel stack.